**After changing models, the "let me look that up" line before tool calls vanished from my logs. I only record `text` blocks. Where did it go?**

Check the `thinking` blocks. In the Claude API, a remark that Claude makes ahead of a tool call can arrive in one of two forms. It may be an ordinary `text` block, or, on some models, it is a progress update delivered inside a `thinking` block. A logger that captures only `text` blocks misses the second form.

Code that runs against several models should handle both block types ahead of the `tool_use` block. Whichever form the remark takes, return the assistant message whole with your tool result, keeping all `thinking` and `redacted_thinking` blocks in their original order.